**Continuing the conversation once the file has been read**

Sending the file's text alone is not how a `view` call gets answered; the second Claude Messages API request repeats what came before. It opens with the user's original prompt. Claude's own turn comes next under the `assistant` role, with both its `text` block and its `tool_use` block. Last is a fresh `user` message whose content is the `tool_result` block. These three make up `messages`. The text editor tool is declared again through an unchanged `tools` list, shown in Python:

```python
tools=[{"type": "text_editor_20250728", "name": "str_replace_based_edit_tool"}]
```